While moving a code-review bot from Claude Sonnet 4.6 to Claude Sonnet 5.6, a developer changes only the model name and runs both versions side by side. She assumes the settings match because her requests never specify how hard the model should work.

They do not match. The effort parameter steers adaptive thinking, the mode in which the model decides how much to think, and its default on the Claude API varies by model:

- `high`: Claude Sonnet 4.6 and Claude Fable 5.2
- `medium`: Claude Opus 5.6, Claude Sonnet 5.6 and Claude Haiku 5.5

With effort unset, her bot ran at `high` on Claude Sonnet 4.6 and now runs at `medium` on Claude Sonnet 5.6. To compare the two models at the same level, she sets the effort parameter explicitly to the same value in both versions.